Work remains after a migration matches the old code's behavior under Anthropic's Claude Code Migration Kit. The port markers are gathered and sorted into two classes, fix-now and document-and-close. Every fix goes out as a separate flagged change, with a parity re-run as its proof, and a gate closes the phase. It may begin only when the Step 6 done-gate has passed and both counts are documented. The `code-migration` skill handles it with `prompts/06-post-parity.md`.